**No more downloading each release by hand on Linux**

Nadia uses Claude Desktop on an Ubuntu laptop and keeps a calendar reminder to fetch the latest `.deb` package and reinstall it. Claude Desktop had become available for Debian and Ubuntu on x64 and arm64 as a `.deb` package in v1.17377.1 (2026-06-30).

A week later, v1.19367.0 (2026-07-07) added automatic updates on Linux through the Anthropic apt repository. New versions of Claude Desktop arrive with the ordinary package upgrade command:

```
apt upgrade
```

They also arrive through unattended upgrades, where those are enabled on the machine. With Claude Desktop updating through the Anthropic apt repository, Nadia can delete her reminder. She gets new versions when she runs `apt upgrade`, or without running it if her laptop has unattended upgrades enabled.